**Before and after: tracing one update through a workspace's limits**

In the Claude Rate Limits API, a workspace limit is either an override stored on the workspace or a value inherited from the organization. Listing the workspace with `include_inherited=true` shows both kinds within one entry and labels each through `source.type`. Suppose a model group starts in this state:

| Limiter type | `value` | `org_limit` | `source.type` |
|---|---|---|---|
| `requests_per_minute` | 1000 | 4000 | `workspace` |
| `input_tokens_per_minute` | 500000 | 10000000 | `workspace` |
| `output_tokens_per_minute` | 800000 | 800000 | `organization` |

The third row is inherited, and an inherited `value` always equals `org_limit`.

An administrator with Admin API credentials sends `POST /v1/organizations/workspaces/{workspace_id}/rate_limits/{rate_limit_id}`. This one endpoint handles both setting and clearing, for a single rate limit group at a time. The body must carry a `limits` array with at least one `{type, value}` entry and no repeated limiter type:

```json
{
  "limits": [
    { "type": "input_tokens_per_minute", "value": 750000 },
    { "type": "output_tokens_per_minute", "value": null }
  ]
}
```

Each row has a different outcome:

- `requests_per_minute` is not named, so its override of 1000 stays. Omitting a type never resets it.
- `input_tokens_per_minute` receives an integer, so the stored override becomes 750000 and its source is still `workspace`.
- `output_tokens_per_minute` receives `null`, which clears an override. None existed, so nothing changes and the row remains inherited at 800000.

The new input-token value takes effect within about an hour, and 500000 applies until it does. Organizations on Claude Platform on AWS cannot set workspace rate limits this way, as the feature is not available there.